**Cloud sessions, Claude Tag and LLM gateways**

Claude Code cloud sessions and Claude Tag aren't part of an LLM gateway deployment. An LLM gateway is a proxy that an organization runs between Claude Code and the model provider. Other surfaces, including the CLI, the VS Code extension, the desktop app, GitHub Actions and the Agent SDK, each have a way to be pointed at it. Cloud sessions can be turned off, and this is done through Admin console controls.